**Claude Opus 5.6: purpose and request settings**

Claude Opus 5.6, identified as `claude-opus-5-6`, is a Claude Platform model built for long-running agentic coding and knowledge work. It accepts the same thinking, effort, and tool choice settings as Claude Opus 5.5. A developer who moves an application from Claude Opus 5.5 can keep those three groups of settings in their existing form, although other parts of a request, such as schemas, tool versions, and beta headers, can break on the newer model.